**Checkboxes on a large scan: Claude keeps missing by a few pixels**

*Headings are located fine, but tiny checkboxes aren't. What are my options?*

Downscaling is a likely culprit, because small elements lose precision when Claude shrinks an image to fit the model's limits. You have two remedies. Use a high-resolution-tier model (2,576 px edge, 4,784 visual tokens), or crop the area containing the checkboxes and send only that. Coordinates for a crop start at the crop's own top-left corner, so add its origin back. This Python assumes the crop was small enough to avoid resizing:

```python
crop_x, crop_y = 900, 1400
x1, y1, x2, y2 = 40, 62, 58, 80  # box returned for the crop
full_box = [x1 + crop_x, y1 + crop_y, x2 + crop_x, y2 + crop_y]
```

Claude's spatial reasoning has limits, so inspect sample results visually before processing at scale.